`--safe-mode` and the `CLAUDE_CODE_SAFE_MODE` environment variable each make Claude Code ignore the `--agents` flag entirely. The `--agents` flag normally passes CLI-defined subagent definitions to `claude`, and an invalid value normally ends the command with exit code 1. With either safe mode control in effect, the whole flag is disregarded, so the definitions it carries are not used in that session.